A developer at a small consultancy wrote a script that adds up token counts from his research agent and kills the run once his estimate passes a limit. Each kill throws away half-finished work, and he has to start over.

A session budget in Claude Managed Agents (beta header `managed-agents-2026-04-01`) replaces that script. A budget is a maximum list cost, set when the session is created. The platform tracks the token cost of every thread in the session at public list prices. When the running total reaches the cap, the session goes idle with the stop reason `budget_reached`, and its files, tool state and conversation stay intact.

If the developer decides that the research deserves more money, he raises the cap with `sessions.update`, and the work continues from where it stopped. The cap is enforced between model requests, so the recorded cost can land slightly past it.